Zero data retention eligibility on Claude Platform extends to the thinking that Claude does between tool calls on the `/v1/messages` endpoint. The status is not unconditional, because Covered Models are subject to restrictions. The feature carrying this status, eligible with restrictions for Covered Models, is interleaved thinking, which lets an agent adjust its plan to what each tool result shows.